A developer who has exported `ANTHROPIC_API_KEY` or `ANTHROPIC_AUTH_TOKEN`, or who has an `ant auth login` profile, does not have to pass any credential in C# code. The Anthropic C# SDK resolves credentials from those three places when the client is created without settings. Hardcoding a key should be avoided, so for work on a local machine the preferred line is the default constructor of `AnthropicClient`:

```csharp
using Anthropic;

// No key appears in the code; the environment supplies the credential.
AnthropicClient client = new();
```